"Can we get an address that only our company uses?" asks Daniel, who maintains the firewall for an online furniture retailer. He wants Claude to read the inventory API and nothing else, and he hopes a narrow firewall rule will enforce that.

Claude Tag in an Anthropic-hosted environment can't give him one. Anthropic's outbound IP addresses are shared across Anthropic services, and dedicated per-organization addresses aren't available. Any allowlist entry Daniel adds admits Anthropic's infrastructure as a whole.

The narrowing happens in Claude instead. A credential's allowed websites setting, configured on the connection, decides which hosts that credential may be sent to, and so scopes which of the retailer's systems Claude can call. The Claude admin lists the inventory API's host there. GitHub works differently: the repositories granted to the channel do the scoping, though git may still clone ungranted public repositories.